A `user.custom_tool_result` event in the Claude PHP SDK is an array with three keys. `'type'` names the event, `'customToolUseID'` carries the `id` of the `agent.custom_tool_use` event from the Managed Agents session, and `'content'` is an array of blocks holding the output. Never send one for a call whose `evaluated_permission` is `deny`, and confirm an `ask` call before running the tool.

```php
[
    'type' => 'user.custom_tool_result',
    'customToolUseID' => $event->id,
    'content' => [['type' => 'text', 'text' => 'All 42 tests passed.']],
]
```